**Options for creating a SPIRE registration entry? Need one for a Claude API workload.**

There are two. A registration entry maps a workload's runtime selectors to a SPIFFE ID, and Anthropic's Workload Identity Federation needs one for each workload that calls the Claude API.

The first option is the CLI, `spire-server entry create`, with `-spiffeID`, `-parentID` and `-selector` flags:

```bash
spire-server entry create \
  -spiffeID spiffe://prod.example.com/ns/inference/sa/worker \
  -parentID spiffe://prod.example.com/spire/agent/k8s_psat/prod-cluster/NODE_UID \
  -selector k8s:ns:inference \
  -selector k8s:sa:worker
```

Replace `NODE_UID` with the node's UID. That parent covers one node only, and a node alias is needed for cluster-wide matching.

The second option applies to clusters that run spire-controller-manager. There you can declare the entry with the `ClusterSPIFFEID` custom resource and skip the command.